For a garden center's plant advisor, a developer sketches one Claude API call that does two jobs. It would return plant IDs in a fixed schema for the shop's code to look up, and it would also produce care advice tied back to the center's own growing guides.

The first job calls for structured outputs, which have Claude return values in a schema. The second calls for citations, which let the product check a reply against its own content. You can't combine citations with structured outputs in one request, so the single-call sketch won't work.

Both features serve as output guardrails for a non-promptable offering, one with limits that the product enforces. The developer picks one for each request: structured outputs where the advisor shows looked-up catalog data, and citations where it replies in sentences that are checked against the guides before display.